Five payment companies sit side by side in a portfolio manager's draft table. Four show a full year of results, one shows only six months, and one of the five reports in euros. He suspects the table compares unlike things.

The data comparability standard of the competitive-analysis skill, in Anthropic's anthropics/financial-services repository, deals with each problem. All competitor metrics must come from the same fiscal year, and exceptions are flagged explicitly, for instance "FY24" vs "H1 2024". The same metric definitions apply across competitors. International figures are converted to USD, with the exchange rate and date noted. In the manager's table, the six-month figure would be labeled as a half-year exception, and the euro figures would appear in dollars along with the rate and date used.